A monthly Claude Team plan with 10 Standard seats shows how the regular bill is calculated. If the billing cycle starts on January 1 and the plan has 10 Standard seats that day, the organization is charged $250 on January 1, which is $25 × 10 seats. Taxes are not part of this figure, and the monthly prices it uses are subject to change.